**Q: To be safe I planned to keep my Anthropic key and `ant` profile configured as a backup while calling Claude Models on Google Cloud (Anthropic managed). Any downside?**

Yes, they can get in the way. For Claude Models on Google Cloud (Anthropic managed), the `ant` CLI authenticates with Google Application Default Credentials instead of an API key or `ant auth login`. Four kinds of settings can take precedence over your Google Cloud settings: an API key, an authentication token, a configuration profile, and Anthropic's federation variables. Rather than serving as a backup, any of them may be selected in place of Google Cloud, so leave competing settings unset before you run a command. Then run `ant auth status` and check that the `Google Cloud` row is marked `(active)`.